**Questions and answers about the Unreal Engine Skills plugin**

**What is it?**
Unreal Engine Skills is a Claude Code plugin found in the claude.com plugin marketplace. Its job is to give Claude Code direct control of Unreal Editor.

**How do Claude Code and the editor communicate?**
They use the Model Context Protocol, abbreviated MCP. The user issues requests from Claude Code and does not have to leave the terminal.

**Which kinds of content work does it handle?**
The marketplace listing names spawning actors, authoring materials and building UI widgets. For effects, animation and rigging, it names configuring Niagara VFX, scripting Sequencer animations and setting up Control Rigs.

**Does it cover gameplay logic and testing too?**
Yes. Users can edit blueprints, wire up Gameplay Ability System logic and run automation tests. The listing presents all of these tasks as a partial list and says that much more is possible.

**Can a studio adapt the plugin to its own way of working?**
It can. The plugin supports project-specific Agent Skills, which override the plugin's defaults and are intended for custom studio workflows.

**What safety rules come with it?**
Unreal Engine Skills has built-in rules that enforce saving both before and after bulk changes, serial execution so that game-thread deadlocks are avoided, and compilation wait guards.